Vision support for Claude Haiku 3.5 and token-efficient tool use were both part of the Claude Platform release of February 24, 2025. With vision support added, Claude Haiku 3.5 was able to analyze images. Token-efficient tool use was a tool use implementation that Anthropic released to improve overall performance when using tools with Claude.